The "Event Handling Pattern" example is a Flutter guide for the Zoom Video SDK. It sits in the video-sdk skill of the partner-built Zoom plugin, which is kept in Anthropic's anthropics/knowledge-work-plugins GitHub repository. Its central advice has two parts: bind the SDK event listener early, and send all events through one reducer or state manager, meaning a single place in the app where incoming events change state.